A plugin author wants to try her new skill once in Claude Code with none of the shipped skills loaded next to it. So far she has edited a settings file before each test and reverted it afterwards.

An environment variable saves the edit. Setting `CLAUDE_CODE_DISABLE_BUNDLED_SKILLS` to `1` turns off Claude Code's bundled skills, the ones that come with the tool, for one session. She sets it in the shell before starting Claude Code:

```bash
export CLAUDE_CODE_DISABLE_BUNDLED_SKILLS=1
```

The settings-file counterpart is the key `disableBundledSkills`. Whichever of the two turns bundled skills off, the other can't turn them back on. With the variable at `1`, `"disableBundledSkills": false` in a settings file does not restore them. With the setting at `true`, the variable can't restore them either.